**Q: I'm new to the Claude Agent SDK and found the research agent in Anthropic's claude-cookbooks repo. Is it a team of cooperating agents, like an orchestrator with subagents?**

No. The architecture diagram for that example, in `claude_agent_sdk/research_agent/architecture_diagram.md` of the anthropics/claude-cookbooks GitHub repository, shows just one agent. The user talks to a single Research Agent, and that agent calls a set of tools. The top of the Mermaid diagram captures the whole chain:

```mermaid
graph TD
    User[User] --> Agent[Research Agent]
    Agent --> Tools[Tools]
```

The `claude_agent_sdk` folder as a whole holds recipes that range from SDK fundamentals to multi-agent orchestration, but the research agent's diagram has no second agent in it.